Diego leads a four-person mobile team and wants every new pull request, and every later update to one, to get an automated review.

The README of the Claude Code Base Action, a GitHub Action that runs Claude Code in workflows, has an example for this. It triggers on `pull_request` events of types `opened` and `synchronize`, runs on `ubuntu-latest`, and checks out the code with `actions/checkout@v6` and `fetch-depth: 0`:

```yaml
on:
  pull_request:
    types: [opened, synchronize]

jobs:
  code-review:
    runs-on: ubuntu-latest
    steps:
      - name: Checkout code
        uses: actions/checkout@v6
        with:
          fetch-depth: 0
```

The next step runs `anthropics/claude-code-base-action@beta` with this prompt: "Review the PR changes. Focus on code quality, potential bugs, and performance issues. Suggest improvements where appropriate. Write your review as markdown text."

One warning applies. The base action enforces no trust boundaries of its own, so a workflow that processes untrusted input such as fork pull requests should use `anthropics/claude-code-action` instead.